**I've heard deferred tools can be edited any time without upsetting Claude's thinking. True?**

Only up to a point. On Claude models with preserved thinking, the prefix check fails when content that came before a thinking block has changed. A tool with `defer_loading: true` is outside both Claude's context and that check until a message or a tool search result refers to it. During that window you can add, update, or remove it, and none of that is a change.

After the first reference, those same edits do count, and they can invalidate the thinking. The flag isn't free to flip either: turning `defer_loading` on or off counts as changing `tools`.